A terminal value at 50-70% of enterprise value, a tax rate of 21-28%, and terminal growth lower than the weighted average cost of capital (WACC) are three of five validation tests for a discounted cash flow (DCF) model about to be delivered. The other two confirm that operating expenses are driven by revenue instead of gross profit and that the file name follows `[Ticker]_DCF_Model_[Date].xlsx`. All five make up the validation part of the final output checklist in the dcf-model skill of Anthropic's anthropics/financial-services GitHub repository.